Priya manages sales for a small commercial cleaning firm, and her team relies on the labels in their contact records. She wants her prospects ranked, yet she fears that the weakest ones will be quietly relabeled as dead ends along the way.

Under the lead-triage skill in Anthropic's Small Business plugin, a low score does not change a record's labels. The skill tells Claude never to change a lead's lifecycle stage or mark a lead Unqualified unless the owner explicitly asks.

Both labels are HubSpot fields: the stage is `lifecyclestage` and the status is `hs_lead_status`. They matter because the skill uses them as its filter, fetching contacts whose `lifecyclestage` is `Lead` or `MQL` and whose `hs_lead_status` is not `Unqualified`. A lead marked Unqualified would fall out of that pull. The change therefore waits for an explicit request from the owner.